**Q: I deleted a session right after it finished, and its last memory store edits are gone. Can I get them back? This is self-hosted Claude Managed Agents.**

No. Changes that the sandbox hadn't saved before the deletion are unrecoverable. You can prevent the loss next time by giving the sandbox time to save. Whenever a session uses a memory store, point your client at your server and delete the session in this order:

1. Wait until its status is no longer `running`. Otherwise the server can refuse to archive it.
2. Copy out the `/workspace` files that you want, since archiving removes the volume.
3. Archive the session.
4. Wait 2 minutes, and then delete the session.